**Summarizing only some of a Claude Code conversation**

Sometimes just one stretch of a Claude Code conversation needs shrinking to free space in the context window, and summarizing everything with `/compact` would be more than you want. Claude Code handles this by letting you pick a single message as the reference point and apply either **Summarize up to here** or **Summarize from here** to it. Both choices are reached through one command, which lets you select the message:

```
/rewind
```